**People can't use Claude Desktop after a sign-in policy rollout**

When members of an organization lose access to Claude Desktop right after IT deploys a sign-in restriction, one cause is an organization ID that belongs to someone else or was mistyped. Only people who are also members of an organization holding the deployed ID can still get in. Pushing out the right ID and getting everyone to restart the app restores access. Verifying the value ahead of rollout avoids the problem, and the key to verify is `forceLoginOrgUUID` in the Claude Desktop policy.